Anthropic reads and writes the customer's bucket, so an AWS organization that keeps outside accounts out through resource control policies (RCPs) has something to arrange ahead of time. The request to make, and to make early, is an exception for Anthropic's AWS account. Picking the bucket's cloud account and region should likewise be finished before work begins. Both tasks are groundwork for Enterprise Frontier Safeguards, the beta feature on Claude Platform on AWS.